Kenji set permissions one by one for each action of a newly added analytics integration. He expected that to govern the vendor's packaged instructions too, but those are unaffected, and he wants a person to sign off whenever Claude pulls one in.

The instructions are MCP skills that Claude Code loads from a connector over the Model Context Protocol, and per-tool controls don't apply to skills. To restrict a connector's skills together with its unconfigured tools, Kenji opens the connector in **Organization settings > Connectors** and changes **Default restriction for unconfigured tools**:

* **Restrict to Always ask**: Claude needs approval each time it loads a skill.
* **Restrict to Blocked**: no skill loads, including typed commands.

He chooses **Restrict to Always ask**, knowing that the choice also covers any of the connector's tools he hasn't configured.